Changing how the Model Context Protocol (MCP) project governs itself involves three parties. A Lead Maintainer, one of the project's final decision makers, has to put the change forward, because Contributors, Maintainers and other Core Maintainers cannot propose it. Two-thirds of all Core Maintainers, who steer the project's direction, must then approve it for it to take effect. LF Projects, LLC must approve the change as well. This path is MCP's governance amendment process.